**Putting blocks into a beta system message in Java or C# (Claude API version 2026-10-21)**

Text, a tool addition, or a tool removal can be placed in a beta system message in Java v3 through `ofText`, `ofToolAddition`, and `ofToolRemoval`, all found on `BetaSystemMessageParam.Content.SystemMessageContentBlock`. C# v13 is equally strict about the element type. Passing the general `List<BetaContentBlockParam>` as beta system content no longer works, because the conversion to `BetaSystemMessageParamContent` is gone. Give that class a string, or rebuild the list out of `SystemMessageContentBlock` values.